**Batches by voice part, and a way to halt**

A choir's sheet-music library has agents check catalog entries for two thousand scores. The librarian wants the work divided by voice arrangement, wants unreadable entries noted without sinking the whole job, and wants to call everything off when a concert deadline takes over.

In Claude Managed Agents (beta), this job is a workflow run: the execution of a program that the session's agent writes to run many agents. Although the agent writes the program, the developer can guide how the run does its work, including how it splits the work and what it does when an agent fails. An instruction could read: "Split the scores by voice arrangement. If an agent fails, continue with the others and report what failed."

Halting goes through the agent too. To stop a run, ask the agent to stop it.